**How much faster does document analysis get at BlueFlame AI with Claude? I heard it roughly halved.**

The reported drop is much larger than half. Anthropic's case study of BlueFlame AI says that with Claude the company cut document analysis time from more than 4 hours to minutes, a result it headlines as "Minutes not hours." BlueFlame is a small financial services company that serves lean investment teams, and its clients analyze large amounts of unstructured data, such as private equity deal rooms full of documents.